**Starting every conversation in the same mode**

Each time Henrik opens a new conversation with Claude in VS Code, his first move is to switch the mode selector to plan mode. He maintains a large billing service and keeps a sticky note on his monitor so he won't forget.

The Claude Code VS Code extension has a setting for this: `claudeCode.initialPermissionMode`. It sets the permission mode that new conversations start in and has no default value. It accepts these values:

- `default`, or its alias `manual`, which both select **Manual** mode
- `plan`
- `acceptEdits`
- `bypassPermissions`, which needs `claudeCode.allowDangerouslySkipPermissions` turned on; use that setting only in sandboxes with no internet access

Henrik searches VS Code's settings for `claudeCode.initialPermissionMode` and sets `plan`. On extension v2.1.225 or later, VS Code reads the value from user settings and ignores workspace values. WSL, SSH, and dev container windows take it from VS Code's remote settings.